Bringing new contractors into Wingspan through Claude involves adding them, placing them on an engagement that already exists, and sending out their invitations. A user might ask with the words "invite [name] to Wingspan", "onboard these people" or "add these contractors". The Wingspan plugin for Claude covers such requests with its onboarding-contractors component.